**Worked example: adding a purchasing playbook to a sales-only setup**

Suppose a contracts team uses the commercial-legal plugin from Anthropic's claude-for-legal repository and has built only its sales-side playbook, the set of contract positions it takes when selling. The team now wants positions for buying as well. A lawyer runs:

```
/commercial-legal:cold-start-interview --side purchasing
```

**Which file is edited.** The team's practice profile belongs at the config path, `~/.claude/plugins/config/claude-for-legal/commercial-legal/CLAUDE.md`, and its section structure follows the template at `${CLAUDE_PLUGIN_ROOT}/CLAUDE.md`. Had the profile existed only at the old cache path, `~/.claude/plugins/cache/claude-for-legal/commercial-legal/*/CLAUDE.md`, the cold-start-interview skill would copy it to the config path before going further.

**What is asked.** Only Part 2, the playbook, runs, and it is calibrated to purchasing. The lawyer is not asked again about Part 0 (practice setting, role, integrations), Part 1 (team, volume, mix) or Part 3 (escalation matrix), because those parts are side-agnostic.

**What changes.** The answers are written under `### Purchasing-side playbook`. Because `### Sales-side playbook` is already populated, the skill tells Claude to leave it untouched. Both sides now have content, so the `**Active side:**` marker in `## Playbook` becomes `both`.

**A variation.** Imagine instead that neither side had been populated. The same command would still work: it would build the purchasing side, set the marker to `purchasing`, and leave the sales side as a placeholder pointer. That pointer would stay until someone ran the flag for the other side:

```
/commercial-legal:cold-start-interview --side sales
```